Worktree support is the reason Git 2.20+ is needed, and API access is the reason the GitHub CLI, `gh`, must be installed. Alongside those two, Python has to be version 3.9 or later. Together these make up the software prerequisites for running the Claude Code Security Reviewer against a pull request through the SAST (Static Application Security Testing) Evaluation Tool, which Anthropic keeps in the `claudecode/evals` directory of anthropics/claude-code-security-review.